The IT team at a furniture retailer is building an admin panel for the hosts that Claude can reach from Slack. One form edits the permitted HTTP methods, and a planned toggle flips a host from permitted to refused. The developer intends to reuse the same minimal request for both.

These two edits need separate handling in the Claude Tag API, a beta for Claude Enterprise organizations only. Each rule is a domain entry in a Claude Tag Bundle, with an action of `{"type": "allow"}` or `{"type": "block"}`. An update that only changes which requests the entry matches can be small: it may send just `match.methods`, and omitted fields keep their values. Turning an allow entry into a block entry, or the reverse, takes more fields than that. The Claude Tag domain fields and rules reference is the place to look up endpoints and match fields before building the toggle.